**Do I have to reopen the stream myself when a fallback model takes over?**

*First time using this. I'm picturing catching the refusal, closing the connection, starting again.*

None of that is necessary when the Claude SDKs' client-side refusal fallback middleware (beta) retries the refusal. It adds the fallback model's events to the stream you already have open. You read a single `message_start`, a `fallback` block at each handover between models, and `usage.iterations` in the final `message_delta`.

Where the refusal permits it, the fallback model carries on from the partial output. Should the API reject that continuation form, the middleware sends the retry one time without it. Still handle refusals in your code, since some are returned to you, such as one with no credit token partway through the output.